**Will dragging in a newer file overwrite the old one in my Cowork project?**

*I drop a fresh `notes.txt` into my project every day and figured it replaces yesterday's. Does it?*

It doesn't. A file you drag into a Cowork project is copied into the project's first folder, and a copied file never replaces one that is already there. When the name is taken, the copy is saved with a number added, so `notes.txt` becomes `notes (1).txt`.

The numbering has a ceiling. If `notes.txt` and every numbered name up to `notes (19).txt` are already taken, the file isn't copied at all. With a daily drop of the same filename, you would reach that point unless you rename or clear out older copies.